**Q: Can I call the Zoom plugin's probe-sdk skill myself, like a slash command? I assumed every skill in the plugin worked that way.**

No. The probe-sdk skill in the partner-built Zoom plugin for Claude has this line in its frontmatter:

```yaml
user-invocable: false
```

It is a reference skill, meant to be used after a request has been routed to a preflight workflow. Its description names the cases where it applies: testing browser compatibility, media permissions, audio or video diagnostics, and network readiness before users join. The Zoom plugin has separate slash workflows, including `/start`, which takes a Zoom app idea and routes it to the right product and build path.